`anthropic-workspace-id` is a header that a Claude API client SDK leaves to the developer. The SDK sends the authentication, `anthropic-version` and `content-type` headers by itself. When the credential is a Developer API key scoped to the organization, the workspace header is required too, and the developer passes it. It names the workspace in which the request runs:

```
anthropic-workspace-id: wrkspc_01AbCdEfGhJkLmNpQrStUvWx
```